*"My IDE offers two choices when I type `MessageCreateParams`. Same class name, different packages. Does it matter which I click?"*

It matters, and the right choice depends on the call you are about to make. The Claude API Java SDK defines `MessageCreateParams` twice, once for the non-beta endpoint and once for the beta endpoint.

For a request sent through `client.messages()`:

```java
import com.anthropic.models.messages.MessageCreateParams;
```

For a request sent through `client.beta().messages()`:

```java
import com.anthropic.models.beta.messages.MessageCreateParams;
```

A quick check is to look for `beta` in both places: if the client path contains `.beta()`, the import should contain `.beta.`, and if the path lacks it, so should the import.